`stop_reason: "end_turn"` in the Claude Messages API sometimes accompanies an empty response, which is exactly 2–3 tokens with no content. This typically occurs when Claude determines that the assistant turn is already complete, particularly after tool results. Two causes are common. One is adding text blocks immediately after tool results. The other is sending Claude's completed response back with nothing added.